An incident-review tool for a ski resort's lift system exports a season of operator logs as one text file of 2.1 million characters. The developer knows only the character count and wants to tell whether Claude Fable 5.2 can read the file in one request.

The model's context window is 1M tokens. On the current tokenizer, which was introduced with Claude Opus 4.7, that equals roughly 2.5M Unicode characters or 555k words. By that estimate the file is likely to fit, though these conversions are approximate.

An older rule of thumb would mislead here. Models from before Claude Opus 4.7 fit about 750k words into 1M tokens, so word-based sizing carried over from them overstates what Claude Fable 5.2 holds. For smaller budgets, 200k tokens is roughly 150k words.